Migration from the Claude Agent SDK to Claude Managed Agents (beta) is largely a mapping exercise. Agents, tools and sessions exist as concepts on both sides, so most of the work is turning SDK configuration objects into their API-side equivalents, for example `ClaudeAgentOptions(...)` into an agent definition. The substantive difference is where execution happens: the SDK runs in a process you operate, and Managed Agents runs in Anthropic's infrastructure. On Amazon Bedrock, parts of the general migration guidance do not apply as written, so consult the Bedrock-specific Managed Agents guidance first.